While reviewing a teammate's pull request, Amara sees a listener that treats every message arriving at the page as call information from the embedded phone. She wants it to act only on messages that come from Zoom and that say what kind of event they are.

The Smart Embed postMessage bridge example in the partner-built Zoom plugin's phone skill (anthropics/knowledge-work-plugins repository) puts two checks at the top of the `window` `message` listener:

```javascript
const ZOOM_ORIGIN = 'https://applications.zoom.us';

window.addEventListener('message', (event) => {
  if (event.origin !== ZOOM_ORIGIN) return;
  const payload = event.data;
  if (!payload?.type) return;
  // dispatch on payload.type
});
```

The first check is origin validation: the listener returns early when `event.origin` is not `https://applications.zoom.us`. The second ignores any payload that has no `type` field. The example gives the reason for the origin check: reliability of Zoom Phone Smart Embed's message flow depends on origin validation, along with strict initialization order.